When a reviewer wants evidence that someone flipped the switch letting API keys perform sensitive Admin API actions in a Claude Console organization, two identifiers lead to it. The change is logged in the Activity Feed, which belongs to the Compliance API. Look there for `claude_organization_settings_updated`, then for the update within it that concerns **Allow API keys to perform sensitive actions**. Both enabling and disabling the setting produce that update, and its name is `api_key_sensitive_actions_enabled`.